**Handling a request for a document that doesn't exist**

A tool on a Model Context Protocol (MCP) server may be asked for a document ID that the server doesn't have. In a server written with the MCP Python SDK, the function checks for the ID first and raises an ordinary exception whose message includes it. The SDK's error handling works with standard Python exceptions, and `ValueError` serves for this case:

```python
def read_document(
    doc_id: str = Field(description="Id of the document to read")
):
    if doc_id not in docs:
        raise ValueError(f"Doc with id {doc_id} not found")

    return docs[doc_id]
```

`docs` is the server's dictionary of documents, and `Field` comes from Pydantic.